**Never stored, or stored but not returnable?**

A flagged message read through the Safety Cases API may lack its text for either of two reasons. In one, a copy was never stored. In the other, Anthropic is unable to hand back the stored copy. The response distinguishes them: the first reason appears as `not_captured` and the second as `stored_copy_unavailable`. Look for the value in the field `details.content_unavailable_reason.type`.